The Claude Academy course "AI Capabilities and Limitations" builds its middle around four core topic sections, in this order: Next Token Prediction, Knowledge, Working Memory and Steerability. Every one of these sections holds two lessons. The first carries the topic's own name, and the second is a "Try It Out" lesson on the same topic. The Knowledge section, for example, contains "Knowledge" followed by "Try It Out: Knowledge".